The address https://addons.mozilla.org/en-US/firefox/addon/browser-control-mcp/ hosts a Firefox add-on that serves as a required companion piece. The extension that depends on it is Firefox Control, listed in the Claude marketplace, which lets AI assistants work with Firefox tabs, history and web content. Anyone adding Firefox Control therefore has two components to install, since the add-on is distributed separately from the extension.